A developer building a freight brokerage assistant on the Claude API moved a slow carrier check into the background so the agent could keep reading dispatch emails. She wondered whether the longer wait changed anything for security.

It does. With async tools on the Claude API, Claude keeps working while a call runs, and the tool's result can appear much later in the conversation than the call that started it. That distance raises the chance that someone can use prompt injection, meaning text planted to mislead the model, to make fake text look like the tool's result.

For the brokerage, a dispatch email could be worded to resemble a passed carrier check. The developer should let her own code decide whether a load gets booked, refusing the booking call until her records, filled by the checking system itself, show that the check passed.